The client list of a procurement bid-drafting product has become uneven. Some suppliers have their storage managed by the vendor, some manage their own, and some are on a different arrangement or none. One developer has been asked to turn this into a lookup table for Claude API traffic.

A platform offering Enterprise Frontier Safeguards (EFS) divides customer requests among four workspaces:

| Customer | Workspace |
| --- | --- |
| The platform holds the customer's bucket | The workspace with EFS on |
| The customer holds their own bucket | The customer's linked workspace |
| The customer gets zero data retention (ZDR) instead of EFS | The workspace for ZDR traffic |
| The customer has neither EFS nor ZDR | The workspace without EFS |

Protected health information must never be sent to a workspace with EFS on. The vendor's own requests fall outside the table: they use its internal organization, without a user profile ID.